Before letting his team use a new research shortcut, a director of research at an asset manager asks what actually happens once someone runs it. Does it produce a first-coverage report in one loose pass, or follow a defined process?

The shortcut is the `initiate` command in the equity-research plugin of Anthropic's anthropics/financial-services repository (Claude for Financial Services), and it points to a defined process. The command gives Claude this instruction:

```
Load the `initiating-coverage` skill and begin the 5-task workflow to create an institutional-quality initiation report.
```

The command therefore acts as an entry point. It has Claude load the `initiating-coverage` skill and start a workflow of five tasks whose goal is an institutional-quality initiation report. According to the repository's README, every output is staged for human sign-off, and nothing in the repository constitutes investment, legal, tax, or accounting advice.